When an organization makes the Artifact tool available to its sessions, with defaults that differ from plan to plan, a Claude Code self-hosted environment needs port 443 egress to `*.frame.claudeusercontent.com`. Without the tool, that host isn't required. An operator in the Team and Enterprise public beta who wants the tool off on a runner, whatever the organization has chosen, sets this environment variable on the runner:

```
CLAUDE_CODE_DISABLE_ARTIFACT=1
```